While debugging an agent run, Mei reads a remote session transcript and finds that a long tool output ends abruptly mid-sentence. A colleague suggests setting the size cap to zero to switch it off.

Zero will not work. The Compliance API endpoint for retrieving remote session messages has two byte caps: `tool_use_input_max_bytes` limits each tool-use input, and `tool_result_max_bytes` limits each text item inside a tool result. Both default to 10000 bytes and accept at most 2147483647. The cut lands on a code-point boundary, and a shortened block carries `truncated: true`. The value `0` is invalid; `-1` asks for the server maximum:

```
GET /v1/compliance/apps/sessions/remote/{claude_remote_session_id}/messages?tool_result_max_bytes=-1&tool_use_input_max_bytes=-1
```

Even with `-1`, the server-side maximum applies, so Mei should still check `truncated`. That flag is also true when the arguments or result were withheld, whatever limit she sets.